Ten million prompt cache read tokens cost $2.50 USD on Claude Fable 5.1 or Claude Mythos 5.1, at $0.25 USD per million. At the newer rate of $0.20 USD per million, the same volume costs $2.00 USD. Input falls from $10 to $8 USD per million tokens, and output from $50 to $40 USD. Those newer rates belong to Claude Fable 5.2 and Claude Mythos 5.2. Cache read pricing varies by model, so neither cache figure should be assumed for other Claude models.